Three terminal tabs, each in a different folder: that is how the developer of a ski resort's lift-status assistant usually works. Today he plans to replace the containers that connect Claude to the lift data while guest services stays online.

The no-gap Docker Compose change for an MCP tunnel in Claude Enterprise fits, provided its four conditions hold, but the tab habit has to go. Every step runs in one shell, in the install's deployment directory. The project names live in the shell variables `OLD` and `NEW`, which later commands read.

The sequence is fixed:

1. Make the change in `config/`.
2. Start the new proxy (`mcp-proxy`) in a second Compose project.
3. Start the new tunnel client (`tunnel-client`).
4. Test the new project with tool calls from Claude.
5. Stop the first project.

Steps 2 through 4 each end with a check that must pass before continuing.